Live spot prices for Brent, WTI, natural gas, diesel and gasoline can be brought into Claude through a plugin from the Claude marketplace. The plugin's listing puts its spot price coverage at 70+ commodities. That MCP server is OilPriceAPI, listed in full as "OilPriceAPI — Oil, Gas & Commodity Prices".